**`systemMessage` from a FileChanged hook**

`systemMessage` is one of the JSON output fields that Claude Code reads from a FileChanged hook, the hook that runs when a watched file changes on disk. In an interactive session, Claude Code displays the value as a brief notification in the terminal. The message goes no further than that: it isn't delivered to the SDK message stream, so a program consuming that stream won't see it.